**Q: Quick check on the Zoom Video SDK for Windows: if I use the "original" aspect when subscribing to a screen share, the whole shared content stays visible?**

Yes. Passing `ZoomVideoSDKVideoAspect_Original` as the aspect argument to `subscribeWithView` shows the full shared content, letterboxed if needed. The Canvas API example in the Windows Video SDK guide of the Zoom plugin, a partner-built Claude plugin in Anthropic's knowledge-work-plugins repository, uses this value:

```cpp
ZoomVideoSDKErrors ret = shareCanvas->subscribeWithView(
    shareWindow_,
    ZoomVideoSDKVideoAspect_Original  // Show full content, letterbox if needed
);
```

In that call, `shareWindow_` is the window handle (HWND) that the SDK renders into, and `shareCanvas` comes from `pShareAction->getShareCanvas()`, where `pShareAction` is the share action delivered to `onUserShareStatusChanged`.